**Not sure our environment key was exposed. Wait for proof or act now?**

*A laptop that may have held `ANTHROPIC_ENVIRONMENT_KEY` for our self-hosted Claude Managed Agents environment went missing. What's the right move?*

Act on the suspicion: revoke the key and generate a replacement immediately. `ANTHROPIC_ENVIRONMENT_KEY` is the environment service key, which authorizes polling your environment's work queue and submitting results to sessions in Managed Agents (beta). Revocation is validated on every request, so it takes effect on the worker's next call. Your own worker will need the new key to keep authenticating. Confirmation won't come from Anthropic, which can detect anomalous usage patterns but cannot know that a key was compromised. Store the replacement in a secrets manager, not in environment files or sandbox images.